**Keeping Claude Enterprise adoption from fading**

New employees should meet Claude during the regular orientation that every new hire attends. Training content should be updated each quarter so that it covers newly released features and what the organization has learned. To find out what works and what needs attention, the organization periodically surveys users, gathers its champions (enthusiastic early adopters) for roundtables, and reviews usage analytics. Anthropic lists these habits for Claude Enterprise under the heading Sustaining Momentum.